Nothing comes back when a database administrator looks for notes on last quarter's move to a new database, and he needs to know what to try next. For an empty search, the search skill in Anthropic's enterprise-search plugin tells Claude to state the query and the sources searched, then offer three ways forward:

```
I couldn't find anything matching "[query]" across [list of sources searched].

Try:
- Broader terms (e.g., "database" instead of "PostgreSQL migration")
- Different time range (currently searching [time range])
- Checking if the relevant source is connected (currently searching: [sources])
```

The bracketed parts are filled in with his query, the time range in use and the tools that were searched. From that reply he can see whether to loosen the wording, change the dates or connect a missing tool.